**CLAUDE.md and Claude Code token use**

CLAUDE.md is a file of instructions that Claude Code loads into context when a session starts. Everything in it occupies tokens from that moment, so detailed steps for a specific workflow, such as PR reviews or database migrations, are present even when you are working on something unrelated. Keep CLAUDE.md to essentials and aim for fewer than 200 lines. Specialized instructions belong in skills, which Claude Code loads on demand only when they are invoked, and moving them there leaves the base context smaller.